**Q: We've set up permissions for every tool our agent can call, so traditional access controls should stop tool misuse, correct?**

No, not for this class of attack. According to Anthropic's "Zero Trust for AI Agents" guide, agents with tool access can be manipulated into using those tools maliciously even within their authorized privileges. The guide says traditional access controls can't prevent this, because the agent is operating inside the permissions it was granted. The harm comes from how an allowed tool is used.

Under tool and resource misuse, the guide covers tool poisoning (compromised tool descriptors, schemas or metadata), tool chaining (legitimate tools combined in harmful sequences) and resource exhaustion (an agent made to call costly APIs repeatedly).